Organizations that over-engineer their AI agents "right out of the gate" are consistently outperformed by those that take a measured approach, according to Anthropic. That approach begins with single agents, used to demonstrate return on investment. It also makes systems observable from the first day and lets data guide later changes to the architecture. Anthropic gives this advice, and makes the performance claim, in its guide "Building effective AI agents."